**How can I put a caveat on one variant so nobody reading `report.html` takes its result at face value?**

Add a `suspicious` object to that variant's entry in the hillclimb `state.json` (schema `hillclimb/v2`). It contains one string, `note`. When the hillclimb renderer builds the eval report, it marks the variant with a WARNING badge and a tooltip.

```json
{
  "id": "v5",
  "suspicious": { "note": "Prompt now quotes wording from two eval cases." }
}
```

The value has to be an object with a `note` key, so a bare string or `true` doesn't match the schema. The field is optional. It is also separate from the variant's `errors` field, which produces the "WARNING N not scored" badge for failed and truncated attempts.